**Q: Our MCP server stores files on a different host from the server itself, and file transfers in Claude Desktop on 3P don't go through. What am I missing?**

Check your egress allowlist. When a managed MCP server (one deployed through `managedMcpServers`) keeps its files at an `https` address on another host, an administrator has to add that host to the egress allowlist by its full name.

The entry has a side effect: once the host is on the allowlist, Claude's shell commands and Web Fetch can reach it as well.

To confirm the cause, open `main.log` in the logs directory. In Claude Desktop 19.56994.0 or later, that log names the host whenever Claude Desktop refuses a file's host.